**Briefing: guardrails on profile changes in the ip-legal plugin**

*Subject.* The `/ip-legal:customize` skill, part of the IP Counsel plugin in Anthropic's claude-for-legal repository, edits a user's IP practice profile. Its instructions limit how Claude makes those edits.

*Confirmation comes before writing.* After reading the config and showing a grouped map of the profile, with one line summarizing each current value, Claude is to ask what the user wants to change. It is then to display the current value, request the new one, explain the downstream effects and confirm. Writing to the config is the last of these steps, followed by a closing note that the next output will reflect the change.

*Sections stay in place.* Claude is told never to delete a section. An IP type that the user wants out of scope gets the value `[Not currently in scope]`, with an explanation of what drops out.

*Edits are single.* The skill asks for one change at a time and rules out re-asking the whole setup interview.

*Some safeguards are load-bearing.* Claude is told to flag guardrail degradation. The skill calls three things load-bearing and says not to remove them: the `[review]` flag, source attribution tags, and `[verify]` tags on cited authorities. Clearance confidence on `/clearance` output is also load-bearing and is not to be suppressed.

*What remains adjustable.* The profile's Clearance and FTO group (FTO is freedom to operate) lets a user change search vendors, clearance confidence thresholds and the FTO opinion format, so a threshold can be edited even though the confidence itself must not be suppressed. The OSS review group, for open source, lets a user change license tier policies, ship-blocker licenses and the review cadence for new dependencies.